Picture an engineer onboarding two new customers at a company that serves Claude through Amazon Bedrock. The first will use Enterprise Frontier Safeguards (EFS), which keeps retained prompts and responses in storage the customer controls. The second won't. Each gets a user profile so that Anthropic can tell them apart, and only the first gets a Bedrock project linked to it. When the engineer creates the second customer's profile, one element is left out: the attestation.